**Questions from an admin running Claude Code on both Claude for Teams and Amazon Bedrock**

*How do the Bedrock developers get started?*
Follow Amazon Bedrock's setup, hand out the environment variables along with instructions for generating cloud credentials, and have the developers install Claude Code. Google Cloud's Agent Platform and Microsoft Foundry teams follow the same pattern with their own provider's setup.

*How do I keep the Teams developers' logins in our organization?*
Set `forceLoginMethod` and `forceLoginOrgUUID` in managed settings. Copy the organization ID from claude.ai/admin-settings/organization, which shows it for Claude for Teams and Claude for Enterprise. Giving `forceLoginMethod` the value `"claudeai"` points developers at claude.ai sign-in.

*Can I push those keys from claude.ai instead of touching machines?*
Server-managed settings arrive only after a developer has authenticated into your organization, which is too late to redirect a first login. Use device management tooling. If you distribute server-managed settings from claude.ai as well, set both keys there too until all clients are on v2.1.299 or later.

*Will the keys break Bedrock sessions?*
Only on machines that still hold an `ANTHROPIC_API_KEY`, `ANTHROPIC_AUTH_TOKEN`, or `apiKeyHelper` credential, or an API key saved by an earlier Claude Console login. Once that credential is removed, the session starts. Who may use Bedrock is decided by the cloud provider's access policies.

*What about a developer using an Anthropic profile or federation credential?*
That session is blocked only when one of those same credentials is also on the machine. The keys don't verify which organization the profile belongs to, so they can't confine profiles to yours.